On his walk home, a secondary school history teacher keeps turning over how to open a unit on trade routes. The idea is too loose to write down, and he thinks better when he is speaking with someone.

Voice mode in the Claude apps fits that moment. Anthropic's November 20, 2025 article on Claude as a thinking partner said that voice mode lets users have natural conversations with Claude on mobile. It named three uses: brainstorming, quick questions and working through problems. Anthropic's rationale was that sometimes an idea needs to be talked through before it is ready to be written down. The teacher can use voice mode on his phone to brainstorm openings aloud with Claude. The article described the feature for mobile, so the phone is the device to use.